**Why a project's sandbox exclusions may have no effect in Claude Code**

If managed settings contain `allowManagedDomainsOnly: true`, or if `allowUnsandboxedCommands: false` comes from managed settings or from `--settings`, a project cannot supply its own excluded commands for the sandbox. Claude Code 2.1.282 (September 24, 2026) made this change, disregarding entries from both project and local settings under those conditions. The setting whose entries are dropped is `sandbox.excludedCommands`.